**Dropping tool output while remembering the call**

An agent can shed the large output of an earlier tool call without forgetting that the call happened. To do so, the old `tool_result` block is swapped for a brief placeholder, and the matching `tool_use` block remains in the history next to unmodified user messages and assistant reasoning. On the Claude API this beta feature is tool-result clearing. It is described as a sub-transcript operation, in contrast to compaction, which flattens the whole transcript into a summary.